Each quarter, an accounting firm's newsletter tool prints the names of colleagues who earned a badge from Anthropic's Claude courses, with the date. An editor types the list by hand, and the firm's Java developer wants to generate it.

The Admin API lists Claude Academy enrollments, each one member's record in one course. The field `badge_issued_at` tells whether and when the member got that course's badge. Its name varies by SDK: `badgeIssuedAt()` in Java, `BadgeIssuedAt` in C# and Go, and `badgeIssuedAt` in PHP. The developer calls `badgeIssuedAt()` on each enrollment and keeps the dates that fall within the quarter.

The badge list isn't a completion list. Some courses offer no badge, and badges can be deleted or revoked, so completion is read from `status.type`. Access needs Claude Enterprise without HIPAA readiness enabled and a `read:academy` key.